A sound engineer receives a file of raw bytes captured by a colleague's Windows video app. Before importing it into her editor, she needs to know how to interpret those bytes.

The colleague's app uses the Zoom Video SDK for Windows, and the "Raw Audio Capture" example in the Zoom plugin, part of Anthropic's knowledge-work-plugins repository, lists the format. According to that example, the raw audio is PCM, which is uncompressed. The sample rate is 32000 Hz. Each sample is 16-bit signed, and the byte order is little-endian. The channel count is either mono (1) or stereo (2).

Since either channel count is possible, she asks her colleague what `GetChannelNum()` reported during capture. The example also warns about a common mistake in FFmpeg: assuming 44100 Hz when the correct rate is 32000 Hz.